**Provider (in Claude Code mod tests)**

A provider, in a test of a Claude Code mod, is an inline plugin whose `engine.create` hook adds a noun to `$`. A mod is a plugin whose behaviour lives in a hooks module, and a noun is a member of the `$` object, such as `$.telemetry`. A test seats a provider when the mod under test calls a noun that belongs to another mod. If no provider is loaded, the `$` build refuses the hook and names the noun that nobody provides.